**`shared.q1` through `shared.qN`**

The keys `shared.q1` through `shared.qN` hold the text-dependent questions and writing tasks of an ELA lesson in `lesson.json`, following the mapping in Anthropic's `k12-lesson-plan-creation` skill. Each question or task takes one numbered key with this shape:

```
{student: <prompt>, teacher?: <what a strong answer cites>}
```

The `student` field contains the prompt. The `teacher` field, marked with a question mark because it is optional, states what a strong answer cites.